One program on and two off is the account state for a company approved to offer Enterprise Frontier Safeguards (EFS) to its end customers on Amazon Bedrock. The two kept disabled for the AWS account are `anthropic-edc`, for Enterprise Data Controls, and `anthropic-efs`, for EFS itself. The one turned on enrolls the account as a platform, and its identifier is `anthropic-efs-platform`:

```bash
aws bedrock put-trusted-access-program-account-enrollment \
  --program-identifier anthropic-efs-platform \
  --opt-in enabled \
  --region us-east-1
```